**Diagnose, correct, rerun: recovering from a failed MCP tunnel setup**

Recovering from a setup failure on an MCP tunnel in Claude Enterprise takes three steps: find the cause in the log, correct it, and run setup once more. The last step changes only if the fix for the specific error names another action. Helm users with the default install name print the log with `kubectl -n mcp-tunnel logs job/mcp-tunnel-setup`. A status code, 401 for example, can appear after `registering certificate` and determines which fix applies. The log entry that states the cause is `init failed`.